Before work goes to a client, gets filed or is acted on, a person at the investment firm reviews and approves it. Responsibility for decisions and regulatory obligations stays with each firm, and investment, legal, tax and compliance advice are not things Claude provides. Anthropic sets out these points under the heading "A person signs off" in its guide "The AI investment firm."